The `input_examples` field gives Claude sample calls for a tool, showing when optional parameters belong in the input, which formats to use and how nested inputs are structured. It is a plain field on the normal `tools` entry in the Claude API, which means no beta header is sent and no beta namespace is used.

```json
{
  "name": "get_weather",
  "description": "Get the current weather for a location",
  "input_schema": {
    "type": "object",
    "properties": {"location": {"type": "string"}},
    "required": ["location"]
  },
  "input_examples": [{"location": "New York, NY"}]
}
```